When a Zoom integration needs only part of the Dashboard, it has narrower options than the broad classic OAuth scopes `dashboard:read:admin` and `dashboard:master`. The partner-built Zoom plugin for Claude lists six: CRC usage statistics under `dashboard_crc:read:admin`, a usage overview for Meetings and Zoom Rooms under `dashboard_home:read:admin`, team chat statistics under `dashboard_im:read:admin`, meetings under `dashboard_meetings:read:admin`, webinars under `dashboard_webinars:read:admin`, and Zoom Room statistics under `dashboard_zr:read:admin`.